A TypeScript wedding-planning app tags its Zod fields through `.meta()` with a custom `x-order` value that controls form layout. The guest schema works when Claude returns a guest list as JSON through the SDK helper. Reusing it for an `add_guest` tool with `strict: true` produces a 400 error naming `x-order`.

Both paths belong to structured outputs on the Claude API, where most keywords outside JSON Schema are rejected. The difference is cleanup. The Python and TypeScript SDK helpers for JSON outputs move nonstandard keywords into `description`, which is why the guest list request passed. Strict tools and raw schemas keep the keywords, so the developer must strip them there.

The field as the tool currently sends it:

```json
"table": { "type": "integer", "x-order": 2 }
```

The field after removal:

```json
"table": { "type": "integer" }
```